# Claude Fable 5.2 and Claude Mythos 5.2 on Amazon Bedrock: a side-by-side look

Both models appear on Bedrock's `bedrock-runtime` endpoint with matching routing options. They differ in who may use them.

| | Claude Fable 5.2 | Claude Mythos 5.2 |
| :-- | :-- | :-- |
| Base model ID | `anthropic.claude-fable-5-2` | `anthropic.claude-mythos-5-2` |
| Prefixes taken | `global`, `us`, `eu` | `global`, `us`, `eu` |
| Prefixes not taken | `jp`, `au` | `jp`, `au` |
| Limited availability | No | Yes |

## Getting access

Any use of Claude on Bedrock begins with a request for Anthropic models, made in the AWS Console at Bedrock > Model Access. Which models you can get depends on the AWS region.

The Mythos models have a further condition. Claude Mythos 5.2 and Claude Mythos 5.1 are open only to organizations that Anthropic has verified through one of its verification programs. The Cyber Verification Program is an example.

## Building the identifier

A request names its model with an inference profile ID. To form one, write a prefix that the model takes, add a period, and append the base model ID. The prefix controls where AWS sends the request through cross-region inference (CRIS). For these two models the results are:

```text
global.anthropic.claude-fable-5-2
us.anthropic.claude-fable-5-2
eu.anthropic.claude-fable-5-2
global.anthropic.claude-mythos-5-2
us.anthropic.claude-mythos-5-2
eu.anthropic.claude-mythos-5-2
```

The previous versions have fewer choices. Claude Fable 5.1 (`anthropic.claude-fable-5-1`) and Claude Mythos 5.1 (`anthropic.claude-mythos-5-1`) take `global` and `us` and have no `eu` prefix. AWS can add prefixes after a model launches, and its Anthropic model cards show the regions in which each inference profile ID works.